**Q: New to this. To find the cheapest Claude model that's good enough on my eval, I start with the smallest one and work up, right?**

Start from the other corner. Lay out model tiers as rows and effort levels as columns, and enter at the highest cost-plausible new-generation tier at low effort. A pass on your quality floor sends you down a tier, and a fail sends you right to more effort. The passing cell becomes the incumbent, and cells projected to cost more are pruned. From the bottom-left, a fail would leave two uphill directions with no way to choose.

Two cells lie outside the grid. Above it is the frontier tier's low-effort cell, an on-fail extension. Below it is your old model at low effort, the round-0 diagnostic.